To give up some capability in exchange for quicker responses and a smaller bill, or to spend more tokens for more intelligence, a Claude Opus 4.8 developer picks among `low`, `medium`, `high`, `xhigh`, and `max`. These are the values of the effort parameter. Anyone upgrading to Claude Opus 4.8 should experiment with them deliberately, because effort probably matters more on this model than on any Opus that came before it.